An analytics lead tells Claude that the claims are "in the lake somewhere," with some also landing as spreadsheet-style extracts each week. He isn't sure which of these counts as a usable source.

Both do under the LOAD-CLAIMS guide of the fraud-detection skill in anthropics/healthcare. The guide treats a data warehouse or lake as a SQL endpoint, so Claude asks which one it is (Snowflake, Databricks, Redshift or BigQuery) and requests a read role. Parquet files on S3 or GCS can be sampled directly with DuckDB:

```
duckdb -c "SELECT * FROM read_parquet('s3://…/*.parquet') LIMIT 100"
```

For CSV extracts, Claude asks where the files land and then lists their columns:

```
duckdb -c "DESCRIBE SELECT * FROM read_csv_auto('<glob>')"
```

Either route gives Claude the column names that the mapping step requires.